Commuters keep asking a transit app's chatbot whether the night buses are running this weekend. The developer's stopgap is a script that scrapes headlines into the prompt, and riders still can't tell where an answer came from.

The web search tool on Claude Platform lets Claude search the web and cite the results it finds. It is a server tool, meaning the Claude API runs the search itself and your code sends back no `tool_result`. With the Python SDK:

```python
client = anthropic.Anthropic()

response = client.messages.create(
    model="claude-opus-5-6",
    max_tokens=4096,
    messages=[{"role": "user", "content": "Are night buses running this weekend?"}],
    tools=[{"type": "web_search_20250305", "name": "web_search", "max_uses": 10}],
)
```

Each search shows up in the response as a `server_tool_use` block followed by a `web_search_tool_result` block. On a long-running turn the API might stop with `stop_reason` set to `pause_turn`. To continue, send the same tools and messages again, adding `response.content` as an assistant message.